An SDK maintainer adds a new way of logging in to Anthropic's own API and asks what the cloud platform clients will do if a user hands it to them. In the Anthropic SDK for TypeScript they refuse it: a platform client rejects any first-party credential option that it doesn't authenticate with.

The CLAUDE.md of the anthropic-sdk-typescript repository spells out the mechanism. Each platform client's constructor starts with `rejectUnsupportedCredentials` from `src/internal/utils/values.ts` and names the options that it accepts. Since only the named ones pass, his new option is rejected until a client opts in.

He also wonders whether someone could slip the option in while copying a client. The check covers `withOptions` too, because the base `withOptions` runs the constructor again.